Scientists who want to delegate an entire workflow to AI need a way to test whether they can trust what comes back. They may also want answers they can verify because the code, assumptions and sources are visible, or help with analyzing sensitive data that does not involve sharing that data. These three skills are the stated learning outcomes of the Claude Academy course AI Fluency for Scientists (beta).